**What agentic pilots did Satispay have going with Claude, and where do humans fit?**

Two pilots were running when Anthropic's case study was written. In issue-to-PR automation, Claude drafted pull requests from tickets filed by other teams, and Satispay's engineers owned the review and the merge. Agentic fraud investigation moved a workflow tied directly to financial loss from having a human in every step to being agent-led, with people kept in the loop on the decisions that warrant it. CTO Fabio Rapposelli said the focus was on automating the task while keeping a human in the loop for critical decisions. "The work ahead is understanding which decisions genuinely need a person, and which ones we've simply been used to making ourselves," he said.